Someone building with Tailwind should get Tailwind classes in the prompt that an interactive design explorer produces, and someone writing raw CSS should get CSS properties instead. Matching the user's styling approach in this way is what Claude is instructed to do by the design-playground template. It is one of the templates of the playground skill, which the Playground plugin in anthropics/claude-plugins-official provides.